**`block.text` in `agent.message` events**

`block.text` holds the words of a text block in the `content` list of an `agent.message` event from Claude Managed Agents. Python code checks `block.type == "text"` first and then prints the text. Passing `end=""` adds no newline between pieces, and `flush=True` writes each piece out immediately.

```python
with client.beta.sessions.events.stream(session_id=session.id) as stream:
    for event in stream:
        if event.type == "agent.message":
            for block in event.content:
                if block.type == "text":
                    print(block.text, end="", flush=True)
```

A complete loop also breaks on the session status that ends the turn.